A logistics company runs an internal IT dashboard, and its developer has been copying the names of company-published Claude add-ons into a spreadsheet by hand. She wants the dashboard to pull that list itself, with recent additions on top.

The Plugins API, available to Claude Enterprise organizations, inventories plugins, the packages that extend Claude for members. In the Python SDK, `client.organization.plugins.list` with `owner_type="organization"` returns the plugins in the organization's own marketplaces (containers of plugins), newest first. She puts an Enterprise Admin API key with the `read:plugins` scope in `ANTHROPIC_API_KEY` and runs:

```python
client = anthropic.Anthropic()

plugins = client.organization.plugins.list(owner_type="organization", limit=20)

# Automatically fetches more pages as needed.
for plugin in plugins:
    print(f"{plugin.id}: {plugin.name}")
```

The `for` loop requests further pages on its own, so she writes no paging code. Here `limit=20` sets the page size and does not cap the total.